Every month the operator of a veterinary-clinic intake assistant tries to shave the Claude API bill by lowering reasoning one notch at a time. The app already uses a current-generation model and a tuned prompt. She never considers the model above hers, assuming that a bigger model means a bigger invoice.

That assumption is unsafe. A Claude model one tier higher can be cheaper per run than a lower tier, so tier order is not a reliable guide to cost order. Her situation is steady-state tuning, where sweeping the effort setting downward from the current level is a defensible way to search. The sweep always includes one extra test: the next tier up at low effort. She runs that single model-and-effort combination on the same eval as the others, then compares its cost and pass/fail result with her current configuration.